One standalone task for each copy, a check of what comes back, and a merged answer at the end: this is the pattern a Claude Managed Agents (beta) coordinator can follow when a request breaks into sub-questions that do not depend on each other. The `{"type": "self"}` roster entry in the `multiagent` block makes copies of the agent available. The guidance on when to use them, and on verifying and combining their reports, is written in the agent's `system` prompt.